**Q: I'm new to this. For an angle change in a QuickDesign talking-avatar video, I figured I should describe the whole scene again in my nano-banana-2 edit prompt so nothing changes. Is that right?**

No, the QuickDesign plugin's UGC video pipeline advises the opposite. It says that re-listing scene details the reference image already shows causes nano-banana-2 to re-paint them, and drift accumulates.

The prompt should do two things instead. First, it pins identity with a line such as "Same person, same outfit, same setting, same lighting, same props." Second, it states only the change you want, for example "3/4 side profile from the right". Other examples in the pipeline include "looking surprised, eyes wider" and "Now without the crystal in mouth — mouth is closed and relaxed".